A paralegal inherits a vendor agreement from a colleague who has moved teams. She needs to learn what it says, where it stands, who approved it, what happened to it along the way and which other agreements are tied to it. She would like to know how much of that Claude can fetch.

The agreement is stored in SpotDraft, and the SpotDraft plugin for Claude lists these tools among those that retrieve contract information:

```
get_contract_list
get_contract_details
get_contract_content
get_contract_status
get_contract_types
get_contract_versions
get_contract_activity_log
get_contract_approvals
get_contract_download_link
get_contract_key_pointers
get_related_contracts
```

Going by the names, her questions line up with `get_contract_content`, `get_contract_status`, `get_contract_approvals`, `get_contract_activity_log` and `get_related_contracts`. The other six name the contract list, details, types, versions, a download link and key pointers. All eleven come with the plugin in the Claude marketplace.